**Q: Our config has `block_ms=1000` for the self-hosted Managed Agents work poller, a nice round second. We also want the loop to finish when there's nothing left. Are we set?**

Not yet, on either count. `block_ms` accepts values from 1 to 999, so 1000 is just outside the range; 999 is the highest you can set. Passing `None` instead makes the poll non-blocking.

Finishing on an empty queue is controlled by a separate option, `drain`, which ends the polling once no work remains. In the Python SDK:

```python
client.beta.environments.work.poller(
    environment_id=environment_id,
    environment_key=environment_key,
    block_ms=999,  # 1-999, or None for non-blocking
    drain=True,    # stop when the queue is empty
)
```

In Go, the non-blocking form is `BlockMs: param.Null[int64]()`, and TypeScript's `client.beta.environments.work.poller()` takes `blockMs: null`.